**A checklist for lab computers**

A teaching assistant named Oluwaseun is preparing Windows machines for a systems programming course. Students will keep their assignments in Linux on those machines and use Claude Code Desktop on them. He needs to know what to install beforehand.

The feature he is preparing for is the WSL session, in which the Code tab of Claude Code Desktop runs Claude Code inside a Windows Subsystem for Linux distribution. It has three requirements:

- Windows 10 or Windows 11 with WSL 2. A machine that has only WSL 1 doesn't qualify, because WSL 1 isn't supported.
- One or more installed distributions, Ubuntu being one example.
- `git` installed inside the distribution.

The last item refers to the Linux side, since a WSL session executes git within the distribution. Oluwaseun checks for `git` in Ubuntu on each computer.